**Keeping plugin eval costs steady on every commit**

*We run `claude plugin eval` on each change to our Claude Code plugin and chart the scores. How do we keep costs predictable and the chart trustworthy?*

Three habits help:

1. Give quick every-change suites only graders that don't call a judge model, such as a regex over the reply or a check that a tool was called. Each judge grader is a real model call on your account.
2. Skip the no-plugin baseline wherever you don't need the delta (`Δ`), the with-plugin minus without-plugin score:

   ```bash
   claude plugin eval . --ablation none
   ```

3. Leave two kinds of data out of any trend you chart: result documents marked `partial: true`, and runs with `skippedPaidGraders`.